To keep requests small, a customer-onboarding agent for an accounting product trims and rewords old turns before resending the conversation to Claude. The team is about to switch models and wonders whether this habit stays safe.

The feature to study is preserved thinking in the Claude API. It applies prefix checks to edits made to earlier turns of a conversation, and trimming or rewording history is editing earlier turns. Two things depend on the model: which edits are checked, and what a failed check does. Behavior seen on the old model is therefore no guarantee for the new one.

There are two outcomes to handle, and code that may run on several models should cover both. The checked edits, the per-model results and the handling for each outcome are given at `https://platform.claude.com/docs/en/build-with-claude/preserved-thinking/prefix-checks.md`.